A bike-share company's backend is in Go, and Lena wants it to ask Claude for a friendly outage notice. She looks for a `Create` method like the C# team uses and wonders how the question should be wrapped.

In the Anthropic Go SDK (`github.com/anthropics/anthropic-sdk-go/v2`), a Claude Messages API request is sent with `client.Messages.New`, which takes a context and an `anthropic.MessageNewParams` value:

```go
client := anthropic.NewClient()

message, err := client.Messages.New(context.Background(), anthropic.MessageNewParams{
	Model:     anthropic.ModelClaudeOpus5_6,
	MaxTokens: 1000,
	Messages: []anthropic.MessageParam{
		anthropic.NewUserMessage(anthropic.NewTextBlock("Write a notice that the Elm Street dock is offline.")),
	},
})
if err != nil {
	log.Fatal(err)
}
```

Her prompt is wrapped twice: `anthropic.NewTextBlock` makes a text block, and `anthropic.NewUserMessage` puts it into a user message. The model is the constant `anthropic.ModelClaudeOpus5_6`. Since the call returns both a message and an error, `err` is checked before `message` is read.